**OAuth redirect URI for Claude connectors**

The redirect URI is the address to which an authorization server returns the user after sign-in. When Claude connects to a remote MCP server over OAuth, the value it sends changes with the surface the person is using. The hosted Claude apps (claude.ai on the web, Desktop, mobile, and Cowork) share a single fixed callback URL, while Claude Code relies on a loopback redirect to the user's own machine. A connector's authorization server has to accept both kinds.